Ravi, a network engineer, is moving a branch office to a new internet provider and wants to confirm beforehand that staff at the new addresses will still reach the company's Claude organization. He can read the current rule from the Claude Compliance API:

```
GET /v1/compliance/organizations/{organization_id}/settings
```

The entry `ip_allowlist_ip_ranges` has `type: "string_list"`, and its `value` is an array of strings naming the IP addresses and ranges that can access the organization. The matching admin setting is "IP allowlist". Ravi compares the new office range with that array. If the array comes back empty, he should remember that the list is empty whenever the allowlist is off. The endpoint reports the enforced state, which may differ from what is configured in the admin console.